# Questions and answers about the business-pulse skill

These answers describe the business-pulse skill in Anthropic's Small Business plugin, which compiles a report called the pulse from a business's connected tools.

**How does it show sales and advertising together?**
With Shopify connected, orders, revenue and the sales trend come from `list-orders` and `run-analytics-query`, measured as this 7 days against the prior 7. With TikTok Ads connected, `report_integrated_get` supplies ad spend, results and cost per result for the last 7 days against the prior 7, and those numbers sit next to the sales trend.

**What happens to late orders?**
Shopify orders that remain unfulfilled past their promise date are named on the watch list. Square's fulfillment issues, read from the Square orders API via `make_api_request` when Square is connected, are handled identically.

**What separates a stalled deal from a slipped one?**
Both are open HubSpot deals caught by the risks scan, the skill's set of trigger checks. A stalled deal has had no activity for 7+ days, while a slipped deal has a closedate in the past.

**What are some of the scan's other triggers, and when does it run?**
It flags unpaid receivables more than 30 days past due, as well as Gmail or Microsoft 365 threads that are `is:important` or contain escalation keywords. It runs alongside the metric pulls, not after them.

**Does it read team chat or phone calls?**
It reads chat. Slack, if connected, is searched for threads with @mentions or urgency signals in owner-relevant channels and for messages directed at the owner or tagged for follow-up. RingEx Chat does the same job through `read_team_chat`, and no call data exists there.